**Can my web page create the Zoom Cobrowse token itself? It would save me from writing a backend endpoint.**

No. The JWT authentication guide in the cobrowse-sdk skill of the partner-built Zoom plugin, which lives in Anthropic's knowledge-work-plugins GitHub repository, says to generate Zoom Cobrowse JWTs (JSON Web Tokens) server-side. Two credentials go into producing them: your SDK key and your SDK secret. The guide is firm that the SDK secret must never be exposed client-side. Creating the token in the browser would put the secret in client code, which is what that rule forbids. Plan on a server component that holds the SDK secret and generates the Cobrowse JWTs there.